An engineering lead, Tomás, asks a teammate why they should spend an afternoon producing fake recipes for their meal-planning prompt. He wants to know what the team gets back for the time.

The Claude Cookbook notebook "Generate synthetic test data for your prompt template" (August 16, 2024) gives two benefits for synthetic test cases, which are made-up values for a template's placeholders.

The first is prompt evaluation: the team can use the cases to see how Claude performs on realistic examples. The second is prompt improvement with multishot examples, meaning examples given to Claude in the prompt. The generated inputs supply one side of the input/output pairs those examples need.

The notebook is in Python, uses the Claude API and sets its model to `claude-sonnet-5-5`. The same batch of invented recipes can serve the team for both testing and building examples.